Something shifted in March at the coffee subscription company where Kwame manages customer retention. Fewer people seem to be reading the emails sent through Klaviyo, and he cannot tell whether the messages are failing to arrive or simply drawing less interest.

For that puzzle, the Klaviyo Skills – Automations.app plugin for Claude offers `klaviyo-deliverability`. Deliverability refers to whether email reaches its recipients. The plugin's listing says the skill diagnoses changes in Klaviyo email delivery and engagement, which are the two possibilities Kwame is weighing. It names the evidence used: redacted reports, branded sending-domain status, and suppression and complaint signals. Those last signals concern addresses held back from sends and recipients who object to messages.

Kwame selects "Add to Claude" on the plugin's page in the Claude plugin marketplace. He then collects redacted reports, his branded sending-domain status, and suppression and complaint figures for the diagnosis.